Claude Sonnet 5.5 without prompt caching, the Claude Platform feature that caches repeated context, would cost 3.1 times as much at `high` effort and 2.4 times as much at `medium`. Effort is the setting that trades cost for intelligence. Those factors use cache reads at $0.10 USD per million tokens; at the $0.20 USD launch price, the `high` factor is 2.8. Anthropic derived them by re-pricing recorded tokens from 478 SWE-bench Pro coding problems, with every input token at the input price and output unchanged.